Fatima generated an MCP (Model Context Protocol) server from a large OpenAPI specification, and its tool descriptions run to many paragraphs each. She also has one server set up twice, once in her local configuration and once as a claude.ai connector. She wonders what Claude Code does in each case.

Claude Code 2.1.84 handled both. MCP tool descriptions and server instructions are now capped at 2KB, a limit meant to prevent OpenAPI-generated servers from bloating context. Descriptions as long as Fatima's are held to that cap.

For the server configured twice, Claude Code 2.1.84 began deduplicating MCP servers that are configured both locally and via claude.ai connectors. The local config wins, so Fatima's local definition is the one in effect.